A librarian at a design college is adding online courses to a resource list. Her catalog template has two fields she never leaves blank: who holds the copyright, and under what license the material is released.

For the Claude Academy course "AI Fluency for creative work", the entries are straightforward. The copyright is dated 2025 and is held by Rick Dakan, Joseph Feller and Anthropic. The course is released under the CC BY-NC-SA 4.0 license, and she should record that identifier exactly, with its version number. For the notes field, she can add that the course is based on The AI Fluency Framework by Dakan and Feller, and that it was supported in part by the Higher Education Authority, Ireland, through the National Forum for the Enhancement of Teaching and Learning.